**Starting the lowest and highest runs of a Claude Code effort test**

To measure the cheapest and the most resource-hungry ends of Claude Code's effort scale, each run needs an empty directory and a level that applies to it alone. The first run creates a folder, enters it and launches at the bottom level:

```bash
mkdir effort-low && cd effort-low && claude --effort low
```

The last run steps out of the previous run's folder, creates its own and launches at the top level:

```bash
cd .. && mkdir effort-max && cd effort-max && claude --effort max
```

An Enterprise admin's per-model maximum still applies, so a request above it runs at that maximum with a notice. The launch option doing the work in both commands is the `--effort` flag.